The text editor + bash coding agent on Claude Platform consists of two client-executed tools: the developer's application carries out their file operations and commands. The application therefore controls which files and which commands are accessible to Claude. If the agent operates on untrusted code, two restrictions should accompany it. One is a constrained working directory, and the other is a command allowlist, a list of the commands that are permitted to run.